A developer messages Amara, the help desk lead: Claude Code is showing a short string of letters and digits at login and asking whether to trust it. The developer has nothing to compare it with.

That string comes from connecting to Claude apps gateway, the company's self-hosted sign-in service. The CLI fingerprints the gateway's TLS leaf certificate on first connect, and the `/login` prompt shows the first 16 characters of the SHA-256 fingerprint as lowercase hexadecimal with no colons.

Administrators should publish the expected fingerprint alongside the gateway URL. This command prints the full value in the same form from the certificate file:

```bash
openssl x509 -noout -fingerprint -sha256 -in cert.pem | cut -d= -f2 | tr -d : | tr 'A-F' 'a-f'
```

Amara posts the output next to the URL on the onboarding page, and developers match the prompt against its first 16 characters.